**The proxy pattern**

The proxy pattern is the recommended approach to credential management for Claude Code and Agent SDK agents. A proxy runs outside the agent's security boundary, the line separating components with different trust levels, and injects credentials into outgoing requests. The agent sends its requests without credentials, the proxy adds them, and the proxy forwards each request to its destination. This gives an agent access to APIs, repositories or cloud services without exposing the credentials themselves.